**I'm new to TestDino and a bit unsure about formatting. When an exploratory session's state gets set through the MCP tools, does it have to be written one particular way?**

Two forms are accepted. In TestDino's session tools, the `state` parameter takes either the display form of a state or its canonical form. The testdino-sessions skill, which is part of the TestDino plugin, adds a recommendation: canonical lowercase values are safest. The display form is allowed, but when you have the choice, the skill's advice points to the canonical lowercase value. Updating state is one of the skill's listed uses, with "update session state to under review" given as a good request for it.